**Could someone paste a full built-in toolset entry for Claude Managed Agents? I'm after `auto` permissions and no browsing or searching.**

This Python dict goes in the `tools` list of `client.beta.agents.create`:

```python
{
    "type": "agent_toolset_20260401",
    "default_config": {"permission_policy": {"type": "auto"}},
    "configs": [
        {"name": "web_fetch", "enabled": False},
        {"name": "web_search", "enabled": False},
    ],
}
```

`default_config` carries the `auto` permission policy, while `configs` turns off `web_fetch` and `web_search` by name, leaving the agent with no web access through those tools.

Under `auto`, a call can pause for your approval, so your event loop has to answer it. Answer `deny` when nobody is watching the run, and never answer `allow` to every paused call.